To help developers build more powerful AI agents, Anthropic released a set of four API capabilities in public beta on May 22, 2025. One let prompts be cached for as long as an hour. The other three were named tools on the Anthropic API: the Files API for storing documents, the MCP connector for reaching remote Model Context Protocol servers, and the code execution tool for running Python code.